Kwame builds a coaching tool that analyzes practice presentations. His bot gets into the meeting, but it can't begin capturing the uncompressed audio and video that his analysis depends on.

When raw recording cannot start in the Zoom Meeting SDK for Windows, the cause is missing recording permission. The Windows reference in the Zoom plugin, part of Anthropic's knowledge-work-plugins repository, lists four ways forward. The app can wait for the host to grant recording permission. It can ask for permission by calling `RequestLocalRecordingPrivilege()` on the recording controller. It can supply an app privilege token, also called a recording token, in the JoinParam, the parameters passed when joining:

```cpp
params.app_privilege_token = recording_token.c_str();
```

The last option that the reference gives is to join as host using `onBehalfToken`. Kwame adds the request call first, so that the bot asks for permission when it finds none.